**Resumable Messages versus streaming error recovery**

Resumable Messages, in beta on Claude Platform, depends on a resumption token, and the API delivers that token only at the end of a response. This sets a limit on the feature. When the connection drops during the first request of a turn, the end of the response never reaches the client, so there is no token and the request can't be resumed. The error recovery steps for streaming messages apply in that case.